**Why an app on a message thread needs its own copy of the history**

Suppose a thread in the Claude Messages API hits a 400 error because a running result was sent and `tools` lacks the wait tool. Continuing the thread can't repair this, as `tools` isn't something a continue request can carry. The app edits its local copy of the conversation, declares the wait tool, and submits everything again. Async tool fixes that rewrite earlier messages follow that route as well. The step is known as replaying the conversation, and it uses a new create request.